**Is the customer still linked after the exchange was rejected?**

Yes, provided the rejection came from repeating an approval for `billing:attribution offline_access` on a connection that already had those two scopes. Nothing about that connection changes, so it needs no repair. An app that was hoping for fresh OAuth tokens needs a different route, which is to unlink the customer and then have them go through linking anew. The error that Claude Platform's Linked billing (beta) returns from the code exchange in this case is `invalid_grant`.